If a Claude Platform integration receives responses from the Files API or the Skills API in the old beta shapes, a leftover header explains it. These APIs have left beta, yet they still accept requests marked with their former beta values and answer them in the beta format. The values to look for are `files-api-2025-04-14` on Files API requests and `skills-2025-10-02` on Skills API requests.